**Four things a Claude Tag domain rule request declares**

A body format, an API version, a beta name and a credential: Anthropic's sample curl call for adding a network rule to a Claude Tag Bundle states each one in its own header. They are `Content-Type: application/json`, `anthropic-version: 2026-10-21`, `anthropic-beta: experimental-claude-tag-2026-10-21` and `Authorization: Bearer $ANTHROPIC_API_KEY`. All four accompany the POST to `/v1/organizations/claude_tag/bundles/{bundle_id}/domains`, the beta Claude API operation named Create Bundle Domain, which stores a rule that allows or blocks requests in the Bundle's sessions.